**Q: I maintain several MCP servers and want one consistent policy for bad retries. When is it an error, and when do I re-prompt?**

The deciding question is whether the protocol broke or needed input is simply absent. The Multi Round-Trip Requests (MRTR) pattern in Model Context Protocol specification version 2026-07-28, in which a server asks for input and the client retries with it, treats the two cases differently:

- **Protocol errors** (malformed JSON, invalid schema, internal server errors): the server SHOULD return a JSON-RPC error response with an appropriate code and message.
- **Requested input left out and necessary to process the request**: the server SHOULD return another `InputRequiredResult` asking for it again, not an error.

Unexpected extra parameters in `InputResponses` trigger neither response, because the server SHOULD ignore whatever it does not recognize or need.